**Tool schemas render into the request, so recaps are redundant**

A tool schema is the definition of a tool supplied to the Claude API, and it is already rendered into each request. A system prompt that goes on to list the same tools in prose, known as a tool recap, adds tokens to the prefix and restates what the schemas contain. Such recaps should be deleted. Because the deletion edits `system`, apply it to new conversations only where possible: a conversation in flight gets a restarted cache and, on models that run the preserved-thinking check, invalid thinking blocks in its history.